While reviewing Claude Desktop configurations after a merger, Yusuf finds that the other company's gateway profile says `external-idp` where his says `interactive`. Some of his laptops run older app versions, and he wonders whether to standardize now.

The two forms of gateway single sign-on are equivalent. `inferenceCredentialKind: "external-idp"` is the **Identity provider sign-in (OIDC)** credential kind, and it is used with `inferenceIdpOidc` and `inferenceIdpAuthFlow`. It matches `inferenceCredentialKind: "interactive"` with `inferenceGatewayOidc`. Amazon Bedrock identity provider sign-in uses the same keys as the `external-idp` form.

Yusuf should wait. The `interactive` form with `inferenceGatewayOidc` keeps working, and it is the form to keep until every device runs Claude Desktop 2.7032.0 or later. Once his whole fleet has reached that version, he can write `external-idp` with its keys.